# How to confirm that a vault secret is gone on self-hosted Claude Managed Agents

On hosted Claude Managed Agents, archiving a vault or a credential purges its secrets. A self-hosted server can leave a secret behind when it uses a secret manager, an optional feature that only self-hosted servers have. With that feature, the secrets of new vault credentials are stored in your own secret manager instead of the server's database, so removing one depends on that second system.

Follow these steps when you retire a credential on such a server.

1. **Note the credential's ID.** You need it to search the log.
2. **Archive or delete the vault or credential.** A successful response doesn't prove that the secret was removed. The request succeeds even when deletion in the secret manager fails.
3. **Check the server's log.** Look for a failed removal that has the credential's ID.
4. **Delete the secret yourself if you find a failure.** Do this in your secret manager, where the secret still sits.
5. **Find out whether your secret manager keeps deleted secrets.** In AWS Secrets Manager and Azure Key Vault, a deleted secret can be recovered until its recovery period ends, so it remains for that long even after a deletion that worked.

Steps 3 and 4 deal with a deletion that failed without the request reporting it. Step 5 deals with a deletion that went through but is still reversible. A clean log therefore settles only the first case.